**The `ip_not_in_allowed_range` error**

`ip_not_in_allowed_range` is an error code, sent with HTTP status 403, that the Claude API's beta endpoint `GET /v1/organizations/ip_allowlist` can return in `error.details.error_code`. It means the organization's IP allowlist is enforced and the request arrived from an address outside the list or from an unknown address. The endpoint that reads the allowlist is subject to the allowlist itself: as long as the list is enforced and holds a range, a request from an unlisted address is answered with `403`.